Franklin Templeton Funds and Insights, a Claude marketplace plugin for public Franklin Templeton fund information, has a stated way of handling unclear fund names. According to its marketplace listing, when a fund name is ambiguous the connector returns candidates. The user can then select the intended fund and share class before continuing.